**Can someone give me a working curl command for adding a workspace to a telemetry destination on api.anthropic.com? I can't tell what JSON to send.**

You don't send any JSON. On the Claude API, the Add a Telemetry Destination Workspace call is an empty POST, with both IDs in the URL:

```bash
curl https://api.anthropic.com/v1/organizations/telemetry_destinations/$DESTINATION_ID/workspaces/$WORKSPACE_ID \
    -X POST \
    -H 'Content-Length: 0' \
    -H 'anthropic-version: 2026-10-21' \
    -H "Authorization: Bearer $ANTHROPIC_API_KEY"
```

Set `DESTINATION_ID` to the destination's `tdst_...` ID and `WORKSPACE_ID` to the workspace's `wrkspc_...` ID. The `Content-Length: 0` header marks the body as empty, and your key goes in the `Authorization` header as a bearer token. A 200 response returns the `TelemetryDestinationWorkspace` entry. Keep in mind that on an `exclude` list this call stops the workspace's spans from reaching the destination.